A general counsel with a small team finds her queue full of routine requests: someone wants a vendor's terms explained, someone else cannot tell what changed between two contract versions. Meanwhile a difficult negotiation waits for attention.

Anthropic describes how it reduced this load internally. Its employees, instead of routing every question through legal teams, use Claude as a preliminary legal assistant. The uses Anthropic lists are reviewing terms of service, understanding contract changes, and drafting compliance responses for internal review. The role is a preliminary one, and the drafted responses are meant to be reviewed internally. Anthropic says routine inquiries get immediate attention this way, ticket volume to legal departments drops significantly, and legal teams can concentrate on complex negotiations.